**Q: So anyone I paid less than USD 600 just drops out of the tax-season-organizer's 1099 package?**

A: Not everyone. The tax-season-organizer skill in Anthropic's Small Business plugin counts a contractor as requiring a 1099-NEC form when paid USD 600 or more for services. Payees paid USD 400 to USD 599 go into a near-threshold table, flagged for accountant review, with a note to verify that no additional payments were missed. The package's summary gives four bullet counts: total contractors paid, the number requiring a 1099-NEC, the number missing a W-9 form (with the January 31 filing deadline noted), and the number near the threshold. The package is labeled "Not tax advice."